For each Google Cloud project that an organization has proved it owns, the Claude API keeps a single record of the per-region encryption keys and storage buckets configured for Claude on Google Cloud's Agent Platform. The organization can neither create nor delete that record, only read it and update it. Its type is `BetaGoogleManagedProjectDataControls`, and it comes back as the response of the beta endpoint `POST /v1/organizations/providers/google/projects/{project_number}/data_controls` (Update Google-Managed Project Data Controls).